The Freeform breakout in Anthropic's agent-sdk-workshop supplies an empty system prompt, but participants do not have to work without examples. The workshop's other breakouts come pre-configured, with tools selected and prompts written, and their configs are worth mining for patterns while filling in Freeform's `config.py`. The system prompts in those configs are the part that most repays a close read.